**A huge jump after a tiny edit**

*One sentence changed in the prompt, score way up. Real?*

Assume it is a measurement bug until a manual cross-check says otherwise. That is the default for any too-good-to-be-true number in the `/claude-api hillclimb` workflow, the loop of running a fixed eval on a Claude-powered app, changing something and running again. Go to the per-case values in `results.jsonl` and recompute the headline score yourself, since aggregation slips such as mean versus sum can look exactly like a breakthrough. Build this cross-check into your process as a routine step. It should not be a lucky catch that depends on someone happening to feel suspicious that day.